**I always put a thin line under my slide headings to make them look finished. I assume Claude does the same when it follows Anthropic's PowerPoint skill?**

That assumption is wrong. The pptx skill in the anthropics/skills repository, which holds Anthropic's instructions for how Claude creates and edits `.pptx` files, forbids the device in capitals: "NEVER use accent lines under titles". The reason it gives is that these lines are "a hallmark of AI-generated slides".

In place of an underline, the skill tells Claude to use whitespace or background color. A title produced under these rules is therefore set off by the empty space around it or by the color behind it, with no rule drawn beneath the text.